**Reading a usage chart across a Claude Haiku 4.5 to Claude Haiku 5.5 cutover**

A chart of input tokens per request usually tells an operator whether prompts are getting longer. On the day a service changes from Claude Haiku 4.5 to Claude Haiku 5.5, that reading fails, because the unit on the vertical axis changes. Tokens are produced by a tokenizer, which divides text into pieces, and the two models divide it differently.

Suppose a single-turn extraction request averaged 5,000 input tokens on Claude Haiku 4.5. With the prompt left exactly as it was, the line would step up to somewhere near 6,500 on Claude Haiku 5.5, an increase of approximately 30 percent. A step of a somewhat different size is no sign of a fault, since the content of the prompt decides the exact amount. The same kind of step appears when Claude Haiku 4.5 is compared with any model on the newer tokenizer, a group that includes Claude 4.7 and later models as well as Claude Haiku 5.5.

The logging code behind the chart needs no change for the tokenizer. Requests and responses have a shape that is independent of tokenization, and only the token quantities differ. The chart's interpretation does need attention: mark the cutover date, avoid averaging across it, and reset any alert threshold from counts taken on Claude Haiku 5.5.

Multi-turn traffic deserves its own chart. Claude Haiku 5.5 keeps thinking blocks (its reasoning content) from all earlier assistant turns in context as input tokens, whereas Claude Haiku 4.5 kept only the latest turn's. Those conversations rise by more than the tokenizer alone accounts for.